When Zoom webhooks lag or fail, an app that tracks meeting state from those events can turn to the REST API and poll for the meeting's status. The partner-built Zoom plugin in the anthropics/knowledge-work-plugins repository recommends this in its meeting, webhooks and OAuth refresh orchestration guide, as the third of its event processing rules, after the ones on idempotency keys and out-of-order events. Detected lag or failure is the trigger for polling, and the component that the guide says to add for the job is a reconciliation worker.